`Content` on a Claude API response in the Anthropic Go SDK lists the blocks Claude produced. With thinking (Claude's internal reasoning) active, one or more `anthropic.ThinkingBlock` items come before the final `anthropic.TextBlock`. A type switch on `block.AsAny()` identifies each one: reasoning sits in the `Thinking` field and the answer in `Text`. On Fable 5/5.1/5.2, Mythos 5/5.1/5.2, Opus 4.7+ and Sonnet 5+, the reasoning string is empty unless the request opted in to display.

```go
for _, block := range resp.Content {
    switch b := block.AsAny().(type) {
    case anthropic.ThinkingBlock:
        fmt.Println("[thinking]", b.Thinking)
    case anthropic.TextBlock:
        fmt.Println(b.Text)
    }
}
```